**Q: I was looking at the cash-flow-snapshot example in Anthropic's Small Business plugin. Are Acme Corp and BlueSky LLC real clients whose numbers were published?**

No, they are sample data. The cash-flow-snapshot skill in Anthropic's Small Business plugin (`small-business`, in the GitHub repository anthropics/knowledge-work-plugins) includes a worked example built on an illustrative scenario: a small services business with QuickBooks and PayPal connected, three active customers, monthly payroll and office rent. The customers Acme Corp, BlueSky LLC and Crestwood Inc, invoices such as INV-112, and amounts such as the USD 22,000 payroll exist only to show how the skill goes from input data to a forecast, flagged risks and a summary.